**Our baseline for a Claude API eval ran each case twice, though we may move to five repeats later. Which count goes into the noise floor?**

Use two, the count the baseline really ran with. The noise floor is computed from the baseline run at its actual rep count, where a rep is one repeated run of a case. It is the half-width of the 95% confidence interval of the paired difference on your target metric, taken at the current n × R: n cases times R reps. A figure based on five reps would describe a run you have not made. For a pass-rate metric, `1/sqrt(n·R)` approximates it, so 25 cases at 2 reps gives about ±14 points.